A landscaping firm checks plant stock at wholesale nurseries with a TypeScript agent. The developer has a working `isAllowed(url)` function, which returns true for approved hosts, and is about to write similar rules for requests that pages make on their own.

A second copy is unnecessary. In the browser toolset (beta, Claude Platform Python and TypeScript SDKs), the driver's request hook, the function the automation library calls before each request, should call the same function that the URL policy uses for `navigate`:

```typescript
// context is a Playwright browser context
await context.route("**/*", (route) =>
  isAllowed(route.request().url()) ? route.continue() : route.abort("blockedbyclient")
);
```

Python drivers register a handler with `context.route("**/*", self._guard)`, read `route.request.url`, call `route.continue_()` for allowed requests and `route.abort("blockedbyclient")` for the rest. In either language, WebSocket handshakes, service-worker requests and redirect hops go unseen by this hook.